**Q: Our Sentry organization enforces SSO. Why would that matter for a token sent to Sentry's hosted MCP server?**

It matters because of what `Bearer` means there. As the Sentry triage quickstart for Claude Managed Agents explains, on Sentry's hosted MCP server (`mcp.sentry.dev`) a `Bearer` token is always one minted by the server's own OAuth flow.

Such a token is bound to the user who approved it. It inherits that user's standing in the organization: the SSO link, 2FA and membership. Organizations with enforced SSO or similar identity policies can reject these user-bound tokens on every API call. Rejection is possible, not certain, and the exact response depends on how the organization is configured.